m5-onboard, the M5Stack provisioning skill in the cwc-makers plugin, states in its description when it should be used. It applies whenever a user plugs in an M5Stack or ESP32 board, or wants to flash, provision or reset one. It also applies when the user says the phrase "m5-onboard go". The workflow is not tied to one operating system, since it runs on macOS, Linux and Windows.